# The `anthropic_beta_memory_stores` Data Source

The Anthropic Terraform provider manages an Anthropic organization and its Claude Managed Agents resources as code. It is in public beta, so breaking changes may require updates to a configuration, and its only official source address is `anthropics/anthropic`. One of its data sources, `anthropic_beta_memory_stores`, lists memory stores: stores of memories that can be attached to an agent's session.

## What it returns

Results arrive in one read-only attribute, `items`. It is a list of objects, and each object describes one store through seven fields: `id`, `name`, `description`, `metadata`, `created_at`, `updated_at` and `archived_at`.

## What it accepts

No argument is required. The five optional ones are `betas`, `created_at_gte`, `created_at_lte`, `include_archived` and `max_items`. An empty block is therefore a complete declaration:

```hcl
data "anthropic_beta_memory_stores" "stores" {}
```

Because this block leaves `max_items` unset, it fetches all items. That argument is a Number giving the maximum number of items to fetch, and a value of 0 behaves the same as leaving it out: everything is fetched.

## The beta header

The data source always sends `agent-memory-2026-07-22` in the `anthropic-beta` header, so the configuration does not need to supply that value. The `betas` argument, a List of String, names further values for the same header. They are sent in addition to `agent-memory-2026-07-22` and in addition to whatever is set in the provider's own `betas`; they replace neither.